"Our network setting is wide open, so why can't Claude load the pricing page?" asks a developer at a bike-share operator. A rule elsewhere permits only the `/stations/` paths on the same host.

That rule explains it. With Claude Tag (API in beta, Claude Enterprise organizations only) in an Anthropic-hosted environment, Agent Proxy looks for a Bundle's domain entry or credential that matches the request. When none does, the host decides the outcome:

- If an allow entry at any precedence level restricts that host to certain methods or paths, the request is refused. Entries for `*`, and entries restricted only by port, don't count.
- For every other host, the request succeeds only when the environment's network access setting permits it.

Because the `^/stations/` allow entry limits this host, the pricing request is refused. Adding the pricing path to that entry's `path_patterns` lets it match.